**When MCP resources are particularly useful**

Resources in the Model Context Protocol (MCP), the data a server exposes for direct inclusion in prompts, are particularly useful in three situations. The first is content that is static or semi-static and frequently referenced. The second is an application that aims to reduce the number of API calls. The third is content that should be immediately available in the prompt context of a model such as Claude.